One request is enough to collect the `request-id` header and the message when you use the Anthropic Python SDK. Place `.with_raw_response` between the resource and the method; the client offers the same property. Read the header with `response.headers.get("request-id")`, then call `.parse()` to obtain the object that a plain `messages.create()` call returns.

```python
# client is an Anthropic() instance
response = client.messages.with_raw_response.create(
    max_tokens=1024,
    messages=[{"role": "user", "content": "Hello, Claude"}],
    model="claude-opus-5-6",
)
request_id = response.headers.get("request-id")
message = response.parse()
print(request_id, message.content)
```